**What the `list-inference-profiles` subcommand prints**

`list-inference-profiles`, a subcommand of `aws bedrock` in the AWS CLI, reports the inference profile IDs that are callable from one AWS region. An inference profile ID joins a routing prefix, a period and a base model ID, as in `global.anthropic.claude-opus-5-5`, and it is what you pass to call a Claude model on Amazon Bedrock's `bedrock-runtime` endpoint. The `--region` flag picks the region being asked about, so swap `us-west-2` for your own.

```bash
aws bedrock list-inference-profiles --region us-west-2
```